**Grading a session's work against a rubric from the start**

When a deliverable such as a teaching unit plan should be graded against a rubric, Claude Managed Agents (beta header `managed-agents-2026-04-01`) lets you request that grading as the session is created. Alongside the opening `user.message`, place one more event in the `initial_events` list of `client.beta.sessions.create` (Python SDK `anthropic>=0.118.0`). That event is `user.define_outcome`. The rubric is mandatory, and a second `user.define_outcome` in the same create call is not allowed. Since `initial_events` is validated all-or-nothing, a failing event prevents the session from being created.